**Q: Our sandbox pods are slow to come up, sometimes over two minutes. Which cma-dispatcher timeout matters, and what are the other defaults?**

Look at `-handoff-wait` (`CMA_DISPATCHER_HANDOFF_WAIT`). It is the time `cma-dispatcher` allows for a Claude Managed Agents (CMA) session to reach a running pod that collects its work item, and it defaults to `120s`. The queue's reclaim window is twice this value, so the default gives 240 seconds, and raising the wait lengthens the window with it:

```sh
CMA_DISPATCHER_HANDOFF_WAIT=180s
```

Two other timings are separate. `-api-request-timeout` defaults to `30s` and limits how long one CMA API request may take before it fails. `-sweep-interval` defaults to `5m` and sets how often sandboxes are checked against the API.